Marisa asked Claude Code to convert several hundred components to TypeScript with many agents at once, and she wants to see the plan before anything touches her repository.

Claude Code runs this kind of job as a dynamic workflow, a JavaScript script that orchestrates many subagents (available on paid plans, with API access, and on Amazon Bedrock, Google Cloud's Agent Platform and Microsoft Foundry; Pro users enable it in `/config`). When her permission mode calls for approval, the CLI prompt lists the planned phases and these choices:

* **Yes, run it** starts the run.
* **Yes, and don't ask again for `<name>` in `<path>`** appears only for workflows run by name.
* **View raw script** lets her read the code first.
* **No** cancels.

`Ctrl+G` opens the script in her editor. With **Yes, run it** or **No** highlighted, `Tab` attaches a comment to her answer.